**Q: Did Sentry replace its Seer debugging agent with Claude when it adopted Claude Managed Agents?**

No, Sentry paired the two. According to Anthropic, Sentry combined Seer, its debugging agent, with a Claude-powered agent that writes the patch and opens the PR (pull request). The result is that developers go from a flagged bug to a reviewable fix in one flow. Anthropic also reports that the integration shipped in weeks instead of months on Claude Managed Agents. Sentry was one of the customer examples in Anthropic's April 8, 2026 announcement of the product.